# How a customer-managed encryption key changes Claude Tag events

Whether an organization uses a customer-managed encryption key affects how much detail Claude Tag events carry in the Activity Feed. The effect differs by the kind of change, and so do the exact conditions. The Claude Tag API is a beta feature for Claude Enterprise organizations, and a Bundle is called a proxy profile in event names.

| Change | Condition | Effect on the event |
| --- | --- | --- |
| Credential or domain entry | Uses a key, or couldn't be checked for one | IDs stay; fields such as `updated_fields`, `hosts` and `methods` are empty |
| Bundle plugins | Uses a key, or couldn't be checked for one | `plugin_ids_incomplete` is `true`; both plugin lists can be empty |
| Bundle repositories | Uses, might use, or couldn't be checked for a key | Removed repositories appear by ID only |

In the first row, the fields are empty whatever the change was, so an empty `updated_fields` tells you nothing about what was edited.

The other two effects also have causes unrelated to encryption. `plugin_ids_incomplete` turns `true` when `plugin_ids_added` or `plugin_ids_removed` was cut at 100 plugins, or when an entry removed from the Bundle wasn't a valid plugin ID. Removed repositories also lose their names when the change used the API and the organization stores data outside the US. Even where a repository name is present, it can be out of date, which makes the GitHub ID the value to rely on.

One omission holds for every organization, with or without such a key: credential and rule events never hold a secret or the wording of a path prefix or path pattern.